The OpenTelemetry `claude_code.safety_event` from Claude Code v2.1.307 through v2.1.311 doesn't cover every tool call. Calls such as these need to be checked through their `tool_decision` event:

- A call approved at a prompt with no category, where no `category` value names the check
- A call that a `canUseTool` callback or `--permission-prompt-tool` tool approved at a prompt only a `PreToolUse` hook required
- An `AskUserQuestion` or `ExitPlanMode` call, declined or not

The exception is a `"sandbox_network"`, `"sandbox_other"`, or `"hook_review"` event sent after the call runs. Versions v2.1.312 and later send no safety events.